Accepting terms is part of the deployment flow for Claude on Microsoft Foundry. When you deploy a Claude model for the first time, the portal presents the Azure Marketplace terms for review and asks you to choose an industry before you configure the deployment name, model version and region scope. Acceptance of those terms and subscription to the Marketplace offer both happen through one control, labeled **Agree and Proceed**.